**Hierarchies, vector search, extra instructions: I keep hearing all three recommended for Claude ticket routing. How do I choose?**

Match the strategy to the problem you're seeing in your Claude API classifier:

- **20+ intent categories:** use a taxonomic hierarchy, meaning a tree of intents with classifiers at every level.
- **Highly variable tickets:** use a vector database and similarity search to retrieve the most relevant examples for each ticket.
- **Expected edge cases**, such as indirect requests or several issues in one message: add explicit instructions or examples to the prompt.

All three are intended for complex scenarios. They go beyond standard prompt engineering techniques and guardrail strategies, so consider them as additions when a complicated queue needs more than those provide.